**Are external keys handled through the API keys resource?**

*I figured an organization's external keys were just another kind of entry under `api_keys` in the Anthropic Python SDK. Is that right?*

They have a resource of their own, `client.organization.external_keys`. Three of its methods return an `ExternalKey`: `create(**params)` sends POST /v1/organizations/external_keys, `retrieve(external_key_id)` sends GET /v1/organizations/external_keys/{external_key_id}, and `update(external_key_id, **params)` sends a POST to that same ID path. Listing with `list(**params)` sends GET /v1/organizations/external_keys and returns `SyncPageCursor[ExternalKey]`. Deleting with `delete(external_key_id)` sends DELETE on the ID path and returns `ExternalKeyDeleteResponse`.

```python
keys = client.organization.external_keys
key = keys.create(**params)
page = keys.list(**params)
result = keys.delete(external_key_id)
```